Two pieces of information are mandatory in every Agent Skill's `SKILL.md`: what the Skill is called and a text that describes it. Both are loaded into Claude's system prompt at startup, before the rest of the file is read. Specific validation rules apply to both: each has a length limit (64 characters for the first, 1,024 for the second) and neither accepts XML tags. The author supplies them in the file's YAML frontmatter as the fields `name` and `description`.